The team behind a fitness studio's scheduling assistant wants Anthropic's back end to reach their IP-restricted login server by the same private path that already carries tool calls. So far the proxy knows about only one destination.

MCP tunnels on Claude Platform, in research preview, can carry the backend OAuth calls (`/token`, `/register` and discovery). The first step is giving the authorization server its own entry under `routes` in the proxy configuration, next to the MCP server:

```yaml
routes:
  mcp: http://your-mcp-server:8080
  auth: http://your-auth-server:8080
```

A change to `routes` calls for a proxy restart. On Docker Compose, run:

```bash
docker compose restart mcp-proxy
```

On a Helm deployment, use `helm upgrade` instead. The remaining steps update the OAuth discovery documents so that they reference `https://auth.<tunnel-domain>`.